A fintech developer's company uses an AI platform that S&P Global's setup instructions never name. She asks whether the finance skills need converting or special software before they can run there.

They don't. The S&P Global Plugin's README says its skills are plain markdown files with no special formatting or tooling required. Any AI platform that supports custom instructions, system prompts or knowledge file uploads can use them. The mechanism varies by platform, but the principle stays the same: load the skill content so the model has it as persistent context.

That gives her two routes. If the platform supports a system prompt or persistent instruction layer, she pastes the skill markdown there. If it supports file-based knowledge retrieval, she uploads the skill file. Either way, the skills require access to S&P Global data through a subscription.